**Q: detekt flags a declaration in anthropic-sdk-java that has to stay as it is forever because of a reflection contract. I believe an annotation on the code is the right fix here, rather than the baseline. Am I right?**

You are. In the anthropics/anthropic-sdk-java repository, a permanent, intentional exemption from a detekt finding is made with an annotation at the declaration, and a reflection contract is the example given in the `anthropic-java-detekt-rules` README:

```kotlin
@Suppress("RuleId")
```

Substitute the ID of the rule that reported the finding for `RuleId`. This approach keeps the reason next to the code. The baseline, `config/detekt/baseline-*.xml`, has a different purpose: it is for pre-existing violations to fix later.